**We're pinned to claude-sonnet-4-6 for now. Must we upgrade to a 5-series model before streaming Managed Agents sessions?**

No upgrade is needed, because `claude-sonnet-4-6` is supported. Six Claude 4-series models work with the Claude Managed Agents session event stream, which is in beta under the `managed-agents-2026-04-01` header:

- `claude-opus-4-8`
- `claude-opus-4-7`
- `claude-opus-4-6`
- `claude-opus-4-5-20251101`
- `claude-sonnet-4-6`
- `claude-haiku-4-5-20251001`

Two of these IDs, the ones for Opus 4.5 and Haiku 4.5, end in a date, so copy them exactly. Among 4-series Sonnet models, `claude-sonnet-4-6` is the only one on the supported list.